**Looking up a plugin ID before a Claude Tag Bundle update**

Adding a plugin to a Bundle starts with knowing its ID. The beta Claude Tag API, available only to Claude Enterprise organizations, expects IDs in `plugin_ids`, written `PluginIDs` in Go, `pluginIDs` in PHP, `PluginIds` in C# and `pluginIds` in Java. Unless your organization has HIPAA readiness enabled, which makes the lookup unavailable, you can get the values from a paginated listing of the organization's plugin IDs. That listing comes from the Plugins API.